`can_use_tool` is the permission callback of the Claude Agent SDK for Python. Version 0.2.140 extended it to work with `query()` and string prompts, so it was no longer limited to `ClaudeSDKClient`. To make this possible, the SDK keeps stdin open, which allows the CLI to send its permission requests over the control protocol.